Naming a "real-world connection" is not enough in a high school science lesson; students have to reason from the science to a social or ethical implication, such as a real-world decision or policy. Five minutes are set aside for that explicit discussion in grades 9–12. Anthropic's `k12-lesson-plan-creation` skill calls the phase Science-Society Connection and regards it as belonging to the vision for high school science in NGSS, the standards framework the skill applies by default, not as enrichment a teacher may skip.